A wholesale craft-supply portal gives each shop a Claude-powered ordering assistant. One shop has a new trading name and has moved to a bigger plan, and the developer fears that sending only those two details will wipe the rest of the shop's record.

The record is a Claude Platform user profile, created once per end customer. `POST /v1/user_profiles/{id}` is meant for changes to a customer's details or account status, such as a rebrand or a suspension, and it alters only the fields in the request:

```json
{"name": "Thimble & Thread", "metadata": {"plan": "large"}}
```

Here `name` replaces the stored name, as `access_type` would replace its stored value. The `metadata` object merges key by key, so `plan` is overwritten and the other keys remain. Any field sent inside `external_user_details` replaces the value stored for that field.